A homeowner who has collected images of interiors and wants a renovation plan tailored to their taste, with costs kept in check and spending balanced between saving and investing, can build one with Claude in a task estimated at 15 minutes. Claude Academy files this workflow under personal use and titles it "Turn inspiration into design plans."